Restarting an interrupted test run does nothing for six museum audio-guide scripts that Claude was meant to write. Those cases hit a tool exception earlier, and the developer's runner saved each as a row with a score of zero so the file would look complete.

That shortcut causes two problems in the `/claude-api build-eval` layout. Resume works by the `(case, rep)` key, meaning the test case plus its repetition number, and skips anything already written to `results.jsonl`. A row for a failed attempt therefore makes resume skip that case forever. The zero also scores a plumbing problem as though the model had failed.

Attempts that fail before producing a scorable output must never be written to `results.jsonl`. They belong in the `errors.jsonl` sidecar, which leaves the key free so that the next resume runs the case again.